A developer who wants to change how many tokens a Claude model spends on its response adjusts the Claude API's effort setting. Calibration is specific to each model: a level measured on one Claude model does not tell you what another model will spend at that level. For that reason, token figures gathered for one model should be measured again when a new model is adopted.